An engineer on a travel-itinerary planner pinned the `inference_geo` setting on the stored agent. Later she added code that tries another model for some trial runs, and she assumed the pin would follow along.

It follows only if she repeats it. In the Claude Managed Agents beta, a session (one run of an agent) can swap its model by passing `{type: "agent_with_overrides", id, version?, ...}` as the `agent` field of CreateSession, with a `model` override inside. An `inference_geo` written in that override is applied. Leaving `inference_geo` out of the override clears the agent's pin for that session.

So her trial code has a choice to make on each call. To keep the pin, it includes the same `inference_geo` value in the `model` override. To run a session unpinned, it omits the field. Overrides are session-local, so the clearing concerns that one session.